**I'm the developer of an agent on self-hosted Claude Managed Agents, and our operator says the server side of workload authorization grants is finished. What's left for me?**

Four steps remain, and you repeat them for every agent that calls the protected MCP server. Workload authorization grants (WAG, in beta) let your server obtain an OAuth access token per agent, so you don't supply a token yourself.

1. Declare the MCP server on the agent.
2. Get the authorization server to allow that agent.
3. Create a vault and add a credential of type `wag` to it.
4. Inspect the response to the credential request to confirm that what you sent was stored.

These tasks belong to the agent's developer, separate from the operator's once-per-MCP-server setup.